A junior engineer named Tomás is writing a helper function that swaps the GitHub credential on a running agent's repository, and he can't decide what arguments the function should take. His first draft put the repository's identifier in the JSON body.

With the Claude API's Update Session Resource endpoint (Managed Agents, beta), both identifiers go in the URL. The route is `POST /v1/sessions/{session_id}/resources/{resource_id}`, and it has two path parameters, each a string:

- `session_id` names the agent session.
- `resource_id` names the resource inside that session, for example `sesrsc_011CZkZCKr6eXym1gWMPdQiu`.

His helper therefore needs the session ID, the resource ID and the new token. The two IDs are placed into the path, and the body carries only `authorization_token`. Token rotation currently works for `github_repository` resources alone.